**Using `/status` to choose a `claude-security` provider**

`/status` in Claude Code shows which `--provider` value to give `claude-security`, the Claude Security plugin's shell scanner. Run `claude` in your terminal, enter `/status`, and look for an `API provider` row and a base URL row. `Amazon Bedrock` maps to `bedrock`, `Google Vertex AI` to `vertex`, and `Microsoft Foundry` to `foundry`. For any other provider, such as `Amazon Bedrock (Mantle)`, scan in a session. With both rows absent, ask your administrator if you use Claude Code through your organization; otherwise use `anthropic`.